**The accuracy floor in Claude model selection**

An accuracy floor is the share of cases that a Claude model must get right before you would ship it, and it is the first thing to settle when choosing a model. Set it from what a wrong answer would cost you. Next, run every model on the same cases and drop any that fall short of the floor. Among the remaining candidates, pick the one with the lowest cost per completed task, which is the run's total cost divided by the tasks completed.